**Q: My Claude Code sessions are short. Auto mode only pays off for overnight runs, right?**

Chad Kunsman of Gusto's AIT Cloud Engineering team found otherwise, Anthropic reported on August 7, 2026. His endpoint investigations, log audits, connector management and doc ingestion across MCP servers run in twenty-minute bursts. He called auto mode, where a classifier screens each action, "the better choice than bypass permissions and far faster than permission prompts," citing its prompt injection protection and its check that actions line up with what was asked. For his most sensitive work on production infrastructure (Terraform, AWS, direct POST calls against live APIs), he switches to accept edits and verifies each tool call by hand, weighing time saved against how catastrophic a mistake would be.